Marta is planning a weekend maintenance window at a fintech startup. She wants to take one network service offline while long Claude Code sessions keep refactoring code on the company's own machines, and she wonders what breaks.

If that service is the self-hosted Agent Proxy, a lot does. While the proxy is down, a Claude Code self-hosted runner that registers through it can't start, and its API calls fail. If the outage lasts longer than that runner's lease, the runner can be removed and then exits, which interrupts the sessions running on it. A session that resumes on another runner loses its unpushed work.

Marta should therefore compare her planned downtime with the runners' lease, expect API calls to fail even during a shorter window, and have work pushed before the window opens.